**Required fields of a `userConfig` option in Claude Code**

`type`, `title` and `description` are required on every `userConfig` value, meaning each setting that a Claude Code plugin prompts its users for. `type` is one of `string`, `number`, `boolean`, `directory` or `file`. `title` is the label in the configuration dialog, and `description` is the help text beneath the field. The value is a strict object, so an unknown key fails validation.

```json
{
  "userConfig": {
    "api_endpoint": {
      "type": "string",
      "title": "API endpoint",
      "description": "Your team's API endpoint"
    }
  }
}
```